**Troubleshooting: HTTP 403 errors when changing memories or controlling deployments**

*Applies to Claude Models on Google Cloud (Anthropic managed), where Google Cloud returns HTTP 403 if the caller lacks the IAM permission that a route needs.*

**Symptom: deleting one memory fails, although the caller holds `memoryStores.delete`.**

```
DELETE /v1/memory_stores/{memory_store_id}/memories/{memory_id}
```

The delete permission covers removal of a whole memory store and nothing smaller. Removing an individual memory is checked against `memoryStores.update`, the permission that also covers creating a memory, changing one, and updating the store. It comes with `roles/claude.user` and `roles/claude.admin`.

**Symptom: redacting a memory version fails, although the caller can read it.**

```
POST /v1/memory_stores/{memory_store_id}/memory_versions/{memory_version_id}/redact
```

The caller probably has `roles/claude.viewer`. Redaction requires `memoryStores.update`, which that role omits. Grant the User or Admin role on the Google Cloud project.

**Symptom: pausing a deployment fails, although the caller holds `deployments.update`.**

```
POST /v1/deployments/{deployment_id}/pause
```

Deployment actions have dedicated permissions. Pausing needs `deployments.pause`, and the `/unpause`, `/run`, and `/archive` routes need `deployments.unpause`, `deployments.run`, and `deployments.archive`. Together with `create`, `get`, `list`, and `update`, they make eight deployment permissions. User and Admin have the full set, and Viewer has just `get` and `list`.

**Symptom: listing deployment runs fails, although the caller holds `deployments.list`.**

```
GET /v1/deployment_runs
```

That permission opens a single route, `GET /v1/deployments`. Listing runs, and fetching one through `GET /v1/deployment_runs/{deployment_run_id}`, both depend on `deployments.get`, which also authorizes `GET /v1/deployments/{deployment_id}`. Any of the three predefined roles supplies it.